**Q: Managed Agents scheduled deployments: how precise, how many, and how do I check my cron?**

The `skill.md` of the Sentry triage quickstart in anthropics/claude-quickstarts gives three figures for deployments, the objects that start agent sessions on a cron schedule. A run may start up to 10 seconds late, the schedule's granularity is per-minute, and one organization can have up to 1,000 deployments. To confirm that the expression fires when you expect, read `schedule.upcoming_runs_at` in the response to `deployments.create`. The quickstart's `deploy.py` prints that field, so look at its output right after creating the deployment.